# Decision guide: which Anthropic TypeScript SDK release added what for Bedrock and Vertex

Teams that reach Claude through the third-party platforms Bedrock or Vertex can use these questions to date a feature in the Anthropic TypeScript SDK (anthropic-sdk-typescript).

**Do you send messages through Bedrock?** The messages API for Bedrock was added in version 0.16.0 (2024-03-04).

**Do you supply your own Google authentication on Vertex?** Support for overriding Google auth came in version 0.19.0 (2024-03-19). That release also reported that the Vertex API was no longer in private beta.

**Do you use tools?** The tool use beta appeared in version 0.20.0 (2024-04-04), but the release that matters for these platforms is 0.22.0 (2024-05-30). It made tool use generally available and available on third-party platforms, with tools support for Bedrock, Vertex and streaming. It also added `Raw`-prefixed aliases for stream event types.

**Do you call the beta messages method?** Version 0.30.0 (2024-10-22) gave both Bedrock and Vertex a `beta.messages.create()` method. The same release added a new model and the `computer-use-2024-10-22` beta to the API.

**Do you count tokens?** Two dates apply. Message token counting was added to the API in version 0.31.0 (2024-11-01), together with PDF support. Vertex token counting was a separate addition in version 0.33.0 (2024-12-17).

**Do you send images or PDFs?** Image inputs for messages came in version 0.15.0 (2024-03-04), PDFs in version 0.31.0, and URL source blocks for images and PDFs in version 0.38.0 (2025-02-27). Those three additions were listed for messages or the API in general, rather than as Bedrock or Vertex changes.